Three healthcare companies are profiled in "How healthcare organizations use Claude Tag," an article that Anthropic published on September 14, 2026, about Claude Tag, the beta product that puts Claude in Slack. Two of them are Insight Health and Tennr. The third, whose business is automating credentialing, licensing, and payer enrollment of providers on behalf of healthcare organizations, is Medallion.